**Q: My assume-role profile works fine in a terminal on the server, but the Claude Desktop SSH session on Bedrock won't sign in. The server goes out through a proxy.**

That combination is a known limit. On a host that reaches AWS only through a proxy, the Claude Code engine can't sign in with a profile that assumes a role, even when the same profile succeeds from a terminal on that host. A terminal test doesn't prove that the session will work.

More generally, for Claude Desktop SSH remote sessions on Amazon Bedrock that use the host's profile (Claude Desktop 7.37095.0 or later, Linux or macOS hosts), make sure the host can reach the AWS hosts that the profile signs in through.